Claude Fable 5.2 at `medium` effort cost more per attempt than Claude Opus 5.5 at `medium` on Anthropic's internal agentic-coding benchmark of 370 repository tasks. Claude Opus 5.5, for which `medium` is the default, came in at under two thirds of the Claude Fable 5.2 cost. The comparison carries a caveat: the Claude Fable 5.2 figure is from a single run with one attempt per task, whereas Claude Opus 5.5 had five attempts per task at that level.